Picture a chat tool whose user presses Stop while a reply from the Claude API is still streaming. The program has to end a stream that it opened with `stream: true` in the Anthropic TypeScript SDK. Leaving the `for await` loop with `break` is one way to do so. The other is a method on the stream object's controller, `stream.controller.abort()`:

```typescript
const client = new Anthropic();

const stream = await client.messages.create({
  model: "claude-opus-5-6",
  max_tokens: 1024,
  messages: [{ role: "user", content: "Tell me a long story." }],
  stream: true
});

function onStop() {
  stream.controller.abort();
}
```